**Check the permission before executing your own tool**

An application that gives a Claude Managed Agents agent a custom tool, say an order lookup, has to know when to execute it and return the output. The output travels in a `user.custom_tool_result` event. Whether the application should run the lookup and send that result depends on the `evaluated_permission` field, so the field gets read first. It is found on the event announcing that the agent invoked the tool, whose type is `agent.custom_tool_use`.